An infrastructure engineer wants to find "anything that looks like bad retry logic" in an enormous repository. He likes that his assistant always sees current code, and he wonders whether such a loose request will work.

Anthropic describes Claude Code's approach as agentic search: there is no embedding pipeline or centralized index, and each developer's instance works from the live codebase. That avoids the failures of a stale index. The tradeoff, Anthropic says, is that the approach works best when Claude has enough starting context to know where to look. Asking it to find all instances of a vague pattern across a billion-line codebase will hit context-window limits before the work begins. The engineer's remedy is codebase setup, layering context with CLAUDE.md files (read automatically each session) and skills (expertise loaded on demand). Anthropic reports that teams investing in this setup see better results.